A company whose GitLab server sits on a private network with no public address will find that Claude cannot be connected to it in an Anthropic-hosted environment. Hosting GitLab yourself is not the obstacle, since instances reachable from the public internet are supported. This reachability condition governs self-managed instances for the GitLab connector in Claude Tag, the integration that lets Claude read repository contents, manage issues, review merge requests and check pipeline status through the GitLab API.